With a demo an hour away, Kwame can't sit out the countdown that Claude Code is showing after his claude.ai usage limit stopped a task. He buys more usage in a browser tab he opened himself, returns to the terminal, and sees the countdown unchanged.

During a usage-limit wait (v2.1.234 or later), Claude Code doesn't check for new usage after an upgrade or purchase made on your own in a browser. It does check after three actions, and continues right away if usage is available again:

- finishing adding usage credits with `/usage-credits`
- signing back in after `/upgrade`
- switching models with `/model`

An exception applies to `opusplan` and other model settings that run plan mode on a different model. Under those settings, Claude Code waits for the reset instead of continuing early.